**MCP methods and their change notifications, as listed in SEP-2549**

SEP-2549, a Model Context Protocol (MCP) proposal created 2026-04-09, describes how clients at that time learned about changes: they called a method to get the current features, then relied on server push notifications.

| Server method | Notification |
| - | - |
| `tools/list` | `notifications/tools/list_changed` |
| `prompts/list` | `notifications/prompts/list_changed` |
| `resources/list` | `notifications/resources/list_changed` |
| `resources/templates/list` | `notifications/resources/list_changed` |
| `resources/read` | `notifications/resources/updated` |

Two methods share one notification type. The proposal is a Final, historical record, and the current MCP specification is authoritative.